**We ship permission rules through Claude Code managed settings. Can't a developer just add allow rules of their own, or pass `--allowedTools`, and widen them?**

Normally Claude Code does add entries from an engineer's own settings to a managed list. To close that, set this top-level key in the managed settings your platform team deploys:

```json
{
  "allowManagedPermissionRulesOnly": true
}
```

Managed settings then become the only settings source of permission rules. Claude Code ignores the allow, ask and deny rules found in an engineer's settings or a project's settings, and it ignores `--allowedTools` as well. Note that this includes local deny rules, so any deny you rely on belongs in the managed file. One flag keeps working: `--disallowedTools` still applies, because all it can do is restrict.